Data-driven, Confident and Innovative are the voice constants, or fixed brand traits, active in an example enterprise proposal, whose tone is High formality, Medium energy and High technical depth. Confident, Direct and Approachable lead an example cold outreach email, whose tone is Medium formality, High energy and Low technical depth. These two worked examples of voice and tone used together appear in voice-constant-tone-flexes.md, a reference file in Tribe AI's Brand Voice plugin.